**Q: Opened the data residency link in the Claude Console and landed on a page titled "Data controls". Wrong place? I also can't click the dropdowns.**

You're in the right area. The address is `platform.claude.com/data-controls/residency`, and when the **Data controls** page opens instead, you use its **Data residency** section. Pick your workspace from the dropdown beside the **Data residency** heading. Under **Inference geo**, choose the permitted geos in **Allowed** and the fallback geo in **Default**, then click **Save** followed by **Confirm**.

Disabled or missing menus can mean that your role doesn't allow the change, in which case ask an organization admin to make it. There is one platform exception: on Claude Models on Google Cloud (Anthropic managed), the Console shows both settings as read-only.